To set up Claude Code work that runs automatically in the cloud, a person working in the CLI types `/schedule`, and a person in a browser opens claude.ai/code/routines. Both routes serve for creating tasks and for managing existing ones. The account needs to be on one of five plans: Pro, Max, Ultra, Team, or Enterprise. What these entry points lead to is the cloud scheduled tasks feature, formerly routines, which is in research preview.